A conference speaker is preparing a talk on large code ports. She wants to put a prompt from the Claude Code Migration Kit on a slide, captioned as the exact text used to move Bun from Zig to Rust. That caption would be wrong.

The kit's README says that its prompts are reconstructions, not transcripts. They were generalized and reviewed against real production migrations, including Bun's 1M+ line Zig→Rust port. According to the README, the real artifacts were messier and more specific: the Bun port's "prompt" was a 576-line rulebook named PORTING.md and a one-sentence kickoff. An accurate slide would call the kit's prompt a generalized reconstruction and would cite PORTING.md, which the README links in the oven-sh/bun repository, as the Bun artifact.